Hannah, a QA engineer at an appliance retailer, wants her generated policy documents to have numbered entries. She ran the edit cell from a notebook exactly as written, printed the plan, and saw no mention of numbering.

In the Claude Cookbook's Python notebook "Generate synthetic test data for your prompt template", the planning text is the plan that `claude-sonnet-5-5` writes before generating values for a prompt template's variables. The notebook edits it with a string replacement:

```python
planning_text = planning_text.replace(
    "each with a question and answer format",
    "each with a question and answer format and associated number.",
)
```

The plan that Claude generated for Hannah may be worded slightly differently, in which case the call has to be rewritten. She should run `print(planning_text)`, copy a phrase that really appears in her plan into the first argument, and put her amended wording in the second.